**Decision guide: which model to use in Claude Code**

Claude Code, Anthropic's AI coding agent, runs on the same models as the Claude app. The choice is not fixed when a session starts: type `/model` at any point to switch mid-session. The questions below follow Anthropic's recommendations for the Opus, Sonnet and Haiku models.

**Is the task everyday development work?**
Pick Sonnet. It is the recommended default and the right choice for most tasks, including feature work, bug fixes, tests, documentation and code review. If you have not chosen a model yet, run `/model` and select Sonnet.

**Is the task large, hard or high-stakes?**
Move up to Opus. It suits large-scale refactors, complex debugging, architecture decisions and high-stakes changes. Do not spend it on trivial edits, because fixing a typo with Opus burns compute.

**Is the task small, and does speed matter most?**
Drop to Haiku. It fits quick questions, formatting, mechanical edits and rapid iteration. Keep it away from big jobs, since handing Haiku a 12-file refactor is asking for a re-do.

| Task in front of you | Model |
| --- | --- |
| Adding tests for a new feature | Sonnet |
| Reviewing code | Sonnet |
| Making an architecture decision | Opus |
| Debugging a complex failure | Opus |
| Formatting a file | Haiku |
| Asking a quick question | Haiku |

One session can use more than one row of this table. A developer might write a feature on Sonnet, type `/model` to switch to Opus when a difficult bug appears, and switch to Haiku for the formatting at the end.